**What comes back after adding a workspace to a telemetry destination in the Claude API? I'm writing the response parser.**

The Claude API's Add a Telemetry Destination Workspace endpoint returns a `TelemetryDestinationWorkspace` object, which stands for one workspace on the destination's workspace list. It has four fields:

- `type`, always `"telemetry_destination_workspace"`
- `created_at`, a date-time string for when the workspace was added to the list
- `telemetry_destination_id`, the destination's ID (`tdst_...`)
- `workspace_id`, the workspace's ID (`wrkspc_...`)

A 200 response has this shape, with placeholder values in the ID fields:

```json
{
  "created_at": "2019-12-27T18:11:19.117Z",
  "telemetry_destination_id": "telemetry_destination_id",
  "type": "telemetry_destination_workspace",
  "workspace_id": "workspace_id"
}
```

Don't make your parser expect an `id` field, because this object has none.